Joining late costs a Claude Managed Agents (beta) client the incremental text of the reply being written at that moment. If the model request was already underway when the stream connection opened, that connection gets none of the live-preview deltas (`event_delta` events) for it, and opting in with `event_deltas[]` does not change the outcome. A client that wants to render a reply as it is generated needs its connection open before the request starts. The reply whose request has started but not finished is the in-flight event.